`401` in response to the direct one-token test request means the LLM gateway rejected your credential. The test is the call you make to the gateway's `/v1/messages` path before opening Claude Code. If your gateway team didn't say which kind of credential you have and you guessed between `ANTHROPIC_AUTH_TOKEN` and `ANTHROPIC_API_KEY`, switch to the other variable and export it again in your shell.